**Why a device might ignore the console's download setting**

Suppose the Enterprise Admin Console allows `all` downloads from SSH hosts and WSL Code sessions, yet one device running Claude Desktop 5.1231.0 or later offers only what `limited` permits. A profile or policy on that device can be the cause. When it contains nothing except app-behavior keys (no inference provider or bootstrap key, for example) and includes the download key, its value overrides the console's. Without such a profile or policy, the console decides. The key to look for in both places is `remoteFileDownloads`.